A `server.ts` file and a Vite config are not shipped with the Chat SDK × Claude Managed Agents quickstart in anthropics/claude-quickstarts. Deploying it on Vercel involves those pieces along with several others: two services in a single project for the page and the API, rewrites for `/api/*` in `vercel.json`, and a function max duration suited to a response held open for a turn. All of this is worked through end to end in Vercel's guide "Build Claude Managed Agents with Vercel Services".